**My skill ships inside a plugin. Is there a way to test the plugin as a whole instead of just the one skill?**

Claude Code has a command for this: `claude plugin eval`. Run it from the Claude Code command line when your custom skill is part of a plugin, which is a package that installs things like skills and connectors together. You write the eval cases yourself. The command grades them and compares the outcome against a run without the plugin, so you can see what the plugin contributes.

Don't confuse it with `claude plugin validate ./my-plugin`, which parses each skill's frontmatter and reports a `SKILL.md` whose frontmatter doesn't parse. For evaluating your skill on agreed test prompts, Anthropic's `skill-creator` skill is the other option.